A UX designer for a home internet provider is mapping what subscribers see during live help. She wants a code to appear that they can read out to staff, and a notice once someone is looking at their screen. She asks the developer what triggers each.

Two session events do, according to the Zoom plugin's customer support co-browsing guide in the GitHub repository anthropics/knowledge-work-plugins. The customer page listens on the `session` object that the Zoom Cobrowse SDK provides at initialization:

```javascript
session.on("pincode_updated", (payload) => {
  document.getElementById("pin-code").innerText = payload.pincode;
  document.getElementById("pin-display").style.display = "block";
});

session.on("agent_joined", () => {
  console.log("Support agent connected");
  showNotification("Agent is now viewing your screen");
});
```

The `pincode_updated` event delivers `payload.pincode`, the PIN that the customer shares with the support agent, and the handler reveals the hidden PIN display. The `agent_joined` handler tells the customer that the agent is now viewing their screen.